**What changed in the Claude Code desktop app in April 2026? I keep hearing it got redone.**

Anthropic released a redesign of the Claude Code desktop app on April 14, 2026. The stated goal was to help developers run more Claude Code tasks at once. The release added a new sidebar for managing multiple sessions, so several pieces of work can be tracked together, and a drag-and-drop layout for arranging the workspace. It also brought an integrated terminal and a file editor into the app itself. Alongside those features, Anthropic included performance and quality-of-life improvements.